# Which images to rebuild when upgrading self-hosted Claude Managed Agents on Kubernetes

Three Kubernetes customizations of self-hosted Claude Managed Agents each add an image build to every upgrade. Go through the questions below, and do the builds that apply while the old release is still running, which is the default timing for extra upgrade work.

**Does the deployment use the egress gateway?** If so, build the egress gateway's image and push it. Its tag has to be the same one that the new release's other images carry.

**Do sandboxes run an image that you built yourself?** Open `kubernetes/sandbox/Dockerfile` in the new archive and compare it with your own Dockerfile. After the comparison, rebuild your image and push it. Skipping this step leaves an outdated image in place, and sessions can then lack features or fail to start.

**Do you copy files in and out of sandboxes with the Files API?** Build the `cma-filesync` image from the new archive and push it. Sandbox pods in this setup can't start without it.

| Customization | Work at each upgrade |
| --- | --- |
| Egress gateway | Build and push its image with the new release's tag |
| Own sandbox image | Compare Dockerfiles, rebuild, push |
| Files API | Build and push `cma-filesync` from the new archive |

The questions are independent, so a deployment with all three customizations does all three builds. Any settings that change as part of the extra work belong in the new release's files only, unless a particular case directs otherwise.